**Q: How does canva-creator figure out how many pictures a Canva template needs?**

It has Claude list every image slot by name. Anthropic's canva-creator skill, part of the small-business plugin, wants entries such as `Header_Image`, `Product1_Image` and `Product2_Image` written out individually, and it forbids rolling them up as "product images." The count varies by format: square Instagram posts usually have 1-2 image slots, while carousels and product grids can have 5+.

The method depends on the owner's Canva tier. On Enterprise, Claude reads the field names from `dataset[].label` on the brand template, fetched with:

```
GET /v1/brand-templates/{id}
```

On Pro or Teams, Claude counts every distinct image rectangle in the template.